Form Creator's listing in the Claude marketplace shows six skills under the heading "What's included". They are analyze-submissions, create-form, display-form, edit-form, list-forms and list-submissions. Four of the names refer to forms and two refer to submissions, meaning the responses that people give on a form. Form Creator is a plugin for working with Jotform forms from Claude.